A school district's cleanup job removes retired plugins every Friday. Last week the connection dropped during one removal, the job tried again, got "not found", and paged the on-call engineer. The plugin was already gone.

The Plugins API for Claude Enterprise organizations behaves this way for two requests: deleting a plugin and removing an installation setting, which controls who can use a plugin.

```
DELETE /v1/organizations/plugins/{plugin_id}
DELETE /v1/organizations/plugins/{plugin_id}/installation_settings/{target}
```

After a `500`, a `503`, or a lost response, the first attempt may have succeeded. If it did, a repeat returns `404`. The job should treat that `404` as success if the IDs in the request are right.

The condition matters because `404` is also the status for any resource that isn't found, so a mistyped ID gives the same answer. Retrying with the exact `plugin_id` read earlier from the plugin list lets the job mark the removal done.